A `UserPromptSubmit` hook can end Claude Code's usage-limit wait. When a claude.ai usage limit resets, Claude Code (v2.1.234 or later) sends a continuation prompt asking Claude to pick the task up where it stopped. If the hook blocks that prompt, the wait ends and the task doesn't continue. A failure that occurs before the prompt reaches the model has the same result. Claude Code tells you the continuation didn't run, and you send a prompt to continue.